**Choosing which models take over, and in what order**

To control which models pick up a refused Claude Messages API request, a developer names up to three of them, and the order written is the order tried until an answer arrives. For `claude-opus-5-5`, one valid chain is `claude-opus-5` followed by `claude-opus-4-8`. Each name goes in an object with a `model` key, inside the `fallbacks` list of the server-side fallback beta. A Python SDK example:

```python
client = anthropic.Anthropic()

response = client.beta.messages.create(
    model="claude-opus-5-5",
    max_tokens=1024,
    messages=[{"role": "user", "content": "How do I prevent buffer overflows in C?"}],
    fallbacks=[{"model": "claude-opus-5"}, {"model": "claude-opus-4-8"}],
    betas=["server-side-fallback-2026-07-01"],
)
print(response.model)
```